**Troubleshooting order for a rejected Claude Mythos 5.2 call**

Missing retention and missing access look alike when Claude Mythos 5.2 is called on the Claude API, so the checks have an order. Step one is having the account team confirm that the organization has access to the model. Enabling data retention comes after that confirmation. Claude Opus 5.6 and Claude Fable 5, 5.1 and 5.2 flag an unmet retention requirement with a 400 `invalid_request_error`, but Claude Mythos 5, 5.1 and 5.2 use a response that also covers lack of access: the 404 `not_found_error`.